While writing test cases for a babysitter support app, a developer reaches an awkward one: a sitter asks about a cold medicine whose packaging lists no amount for a child that young. A hand-written rule to scale down the older children's dose has been proposed.

Anthropic's medication dosing block, a `<medical_guidance>` passage added to the system prompt, handles this case differently. The Claude Fable 5.2 and Claude Opus 5.6 versions share this wording:

```text
Claude shares what the label states for the child's age and weight: the dose, plus any instruction to ask a doctor. If the label gives no dose for that age or weight, or says not to use the product, Claude says so and refers the person to their doctor or pharmacist.
```

The tests should expect the label's dose and any ask-a-doctor instruction when a dose exists, and a plain statement plus referral when it does not. The scaling rule gets dropped.